**Accepting, holding or refusing messages from other Claude Code sessions**

A Claude Code user who wants to decide whether incoming cross-session messages are accepted, held or refused can make that choice in `/config`. The row to look for is labeled "Messages from your other sessions". It was one of two `/config` rows that version 2.1.232 added on August 13, 2026; the other new row was "Dialog expiry".